**Q: I'm wiring up a service that creates Zoom meetings over REST and also listens for webhooks. Does the Zoom plugin for Claude say anything about the bare minimum for coping with failures?**

Yes. The Zoom plugin, found under `partner-built/zoom-plugin` in the anthropics/knowledge-work-plugins repository, includes a guide called "Automatic Skill Chaining: REST API + Webhooks" among the references of its `general` skill. For a workflow that mixes synchronous REST calls with asynchronous webhook events, the guide sets four failure-handling minimums. The first covers REST call failures and when to retry them. The second covers webhook ingestion and when the endpoint acknowledges an event. The third is idempotency, meaning duplicate events are filtered out. The fourth is reconciliation, a periodic REST poll that repairs webhook events the service missed.